Good-looking dashboard numbers do not guarantee that a customer account is safe, and useful account intelligence brings the warning signs to light anyway. That gap between how an account looks and how it is actually doing is what makes the pre-renewal briefing exercise in `anthropics/agent-sdk-workshop` interesting. Anthropic's workshop calls this breakout the Account Intelligence Agent.